A paragliding school files Claude's replies under one key per student question, taken from the first reply. The developer wants to know whether the closing reply shares that key and what it contains.

Each response in Anthropic's Claude Messages API tool loop example has its own message `id`. After the `get_weather` result "Morning fog, then sun. High of 64°F, wind 15 mph." goes back, `claude-opus-5-6` returns:

```json
{
  "id": "msg_018gCsTGsXkYJVqYPxTgDHBU",
  "role": "assistant",
  "content": [{ "type": "text", "text": "Bring a windbreaker, sunglasses, and water." }],
  "model": "claude-opus-5-6",
  "stop_reason": "end_turn",
  "usage": { "input_tokens": 720, "output_tokens": 41 }
}
```

The `id` differs from the first response's `msg_014p7gG3wDgGV9EUtLvnow3U`, so the school's records will hold two identifiers for one question. The content is a single `text` block to show the student, and `stop_reason: "end_turn"` signals that the loop is over.